**Q: Standard cost is a cost figure, so Claude for Manufacturing must store it with the labor rate and margins. And I suppose our export paths and templates are treated as secrets as well?**

Neither is the case. The plugin leaves standard cost out of its sensitive commercial rates, because standard cost comes from the ERP, where plenty of internal people already see it.

Export paths and templates aren't secrets either. Beyond the commercial rates, everything that the `onboarding` setup skill captures counts as a preference and lives in the readable config profile. That covers export paths, shift boundaries, vocabulary, the capability profile, templates, standards and clauses. The values marked sensitive are labor rate, burden rate, margin rules and downtime cost per hour.